Streaming in the Messages API hands Claude's response to your code piece by piece, before the response is finished. For an app with a tool loop, this means the screen can report progress as it happens. A support agent can show "Looking up project..." the moment Claude picks its project lookup tool, where a non-streaming version would display only "thinking..." until the final answer arrived. In Python, a streamed request is sent with `client.messages.stream(...)`.